Terms like "ASC 450 reserves" and "board / audit committee memo" make sense only for in-house counsel, yet they appear in a practice-profile template shared by several roles. For a solo practitioner or firm associate there are two permitted ways to handle such wording: leave that part out, or restate it as the matching solo or firm-associate concept. Accounting-standard language must never end up in a solo profile. Claude receives these instructions from the litigation-legal plugin's `cold-start-interview` skill in anthropics/claude-for-legal.